Fatima's teammate committed `.claude/settings.local.json` to their repository so that everyone would share his approvals. He expected Claude Code to treat it as each person's own file. After Fatima clones the project, its approvals stay inactive until she accepts the trust dialog for the folder.

Normally `.claude/settings.local.json` is a personal file, so Claude Code applies its allow rules and additional directories without the workspace trust step. Two conditions change that: the file is tracked in git, or `.claude` is a symlink. In either case Claude Code treats the file as repository-supplied and holds its rules until the folder is trusted.

Committing the file triggered the first condition. Fatima can read the file and accept the trust dialog to apply its rules. Anyone who links `.claude` to a shared location with a symlink meets the same hold.